**Why some users never see the Connect card**

Two users can call the same protected tool on the same connector and have different experiences. The MCP server, built with lazy authentication (sign-in deferred until a tool needs the account), refuses both calls identically. One user gets a **Connect** card in the Claude conversation. For the other, nothing appears: a token exchange happens silently and Claude retries the call on its own. The second outcome occurs when that user's organization has configured Enterprise Managed Auth for the connector.